**Q: Our client treats a closed event stream with no error as "the turn is done." After upgrading self-hosted Claude Managed Agents from 0.16.0, it's finishing too early on slow jobs. Bug?**

This is expected behavior, and that assumption needs to change. In releases after 0.16.0, a stream closes once 10 minutes pass without an event. No error reaches the client, and the turn may still be in progress.

Update the client to reconnect after such a close and then list past events to catch up. If that change will take you some time, raise `limits.event_stream_idle_timeout` as a stopgap until your clients handle reconnection.